**We're on the Team plan. I figured the Personal connectors tab in Claude Tag would let me require review when Claude uses a member's own connectors. Is that right?**

That tab is the right place, but requiring review of personal connector results is available on the Enterprise plan, so a Team plan doesn't meet the condition.

Personal connectors are a member's own claude.ai connectors, which Claude Tag can use for that member's requests in a Slack channel. The **Personal connectors** tab, under **Claude's access** at `claude.ai/admin-settings/claude-tag`, covers what Claude holds for review when it uses them. An admin doesn't connect anything for personal connectors. Services that Claude reaches with credentials of its own appear on a different tab, **Claude's connectors**.